**Side by side: Claude Managed Agents sessions with and without async tools**

Two sessions can behave differently during a slow tool call, depending on one choice made at session creation. Setting `async_tools` to `{"type": "enabled"}` turns on async tools for that one session. The feature is in beta on select models and requires the `managed-agents-2026-04-01` beta header.

| Question | Default session | Session with async tools |
| --- | --- | --- |
| How is the session created? | Without enabling async tools | With `async_tools` set to `{"type": "enabled"}` |
| What waits for a tool's result? | The agent, which is held up until the result arrives | A script, which the agent wrote and Anthropic's servers run |
| Can the agent reply during a deploy that takes several minutes? | No, not until the deploy ends | Yes |
| Can it draft the release note in the meantime? | No | Yes |
| Do calls have time limits? | Yes | Yes, each call keeps its limit, except calls that run as MCP Tasks |

An agent in the async session still waits, but for different things. Three occurrences end the wait: a script gives output, a script ends, or a message arrives. The agent then has three options, which are to respond, to start more scripts, or to wait again.

Time limits are easy to overlook in the right-hand column. Moving the wait from the agent to a script frees the conversation, but it doesn't lift a call's limit unless that call runs as an MCP Task.